**Why didn't the Managed Agents onboarding ask for my tokens up front?**

*I'm partway through the onboarding interview. It mentioned I'd need a token for one integration, then just moved on. Did it forget?*

That is deliberate. The Claude Managed Agents onboarding flow follows a philosophy called "value before credentials", which it shares with the Console quickstart: you get from an idea to a runnable session before any request for authentication. In the onboarding flow a credential is handled at two moments. It is flagged as soon as the agent's design makes it relevant, which is the mention you saw. It is then collected once, at session setup, where it binds in `sessions.create()` and a smoke test exercises it. Expect the actual request when you reach that step.